A smart greenhouse product gives its Claude agent a backend function named `update` with the description "Updates things." The developer wants the platform to decide call by call whether the function may run, and wonders what information that decision draws on.

In Claude Managed Agents, that mode is the `auto` value of a custom tool's `permission_policy`. A custom tool is one that your application executes. `auto` relies on the tool's name and description, so the description should say what the tool changes. A clearer definition names the effect:

```json
{
  "type": "custom",
  "name": "set_irrigation_schedule",
  "description": "Overwrite the watering schedule for one greenhouse zone.",
  "input_schema": {
    "type": "object",
    "properties": {
      "zone": { "type": "string" },
      "schedule": { "type": "string" }
    },
    "required": ["zone", "schedule"]
  },
  "permission_policy": { "type": "auto" }
}
```

The client still checks `evaluated_permission` on each `agent.custom_tool_use` event, because `auto` can return `ask`.